**`InstallationSettings.List` in the Anthropic Go SDK (beta)**

`client.Beta.Organization.Plugins.InstallationSettings.List` lists the installation settings of an organization plugin. The Anthropic Go SDK offers it in beta. Given a context, the plugin ID and `anthropic.BetaOrganizationPluginInstallationSettingListParams`, it calls GET /v1/organizations/plugins/{plugin_id}/installation_settings and returns `*pagination.PageCursor[anthropic.BetaPluginInstallationSetting]` with an error. Its string argument is the plugin ID, unlike `Update` and `Remove` on the same resource, which take a target.

```go
// params: anthropic.BetaOrganizationPluginInstallationSettingListParams
page, err := client.Beta.Organization.Plugins.InstallationSettings.List(ctx, pluginID, params)
```